**Q: We're an agency with a long client list. Does the Windsor.ai for Social Ads plugin have anything that reviews all of them at once, or is it one client at a time?**

It has an agent for each case. The `portfolio-analyst` agent runs the same Windsor.ai review across many accounts at once and returns one row per client or brand, with flags. Those accounts can be every client of an agency, or every brand, site, location or market of one business. The second agent in this Claude plugin, `social-ads-analyst`, is a paid social analyst for one business or one client, meant for multi-step performance work across that business's ad accounts. For your full client list, `portfolio-analyst` is the match.